Imagine rotating the connect token on a Claude Enterprise MCP tunnel and wondering whether the current token has to be removed to make room. It doesn't. The correct order puts the replacement into your install while the current token is still there, with revocation by an Owner or Primary Owner as the later step. The same order applies to a certificate authority (CA), since a tunnel accepts more than one connect token and more than one CA.